**Of all the Managed Agents resources, which one will my test suite throttle first?** *Each test touches agents, sessions, vaults and environments about equally, and we run many tests in parallel.*

Expect Environments to be the bottleneck. In Claude Managed Agents (beta), every Environment operation, whether a create, retrieve, update, list, delete or archive, shares one limit of 60 requests per minute (RPM) for the whole organization. Agents, Sessions and Vaults get 300 RPM for creates and 600 RPM for everything else.

Parallelism matters here too. Environments are the only group with a listed concurrency cap, at most 5 concurrent; no concurrency figure is listed for the Agents, Sessions and Vaults groups. Going over a limit yields `429` `rate_limit_error` with a `retry-after` header.